A Claude for Government tenant administrator who wants to refuse all cross-organization usage requests while leaving the keys unrevoked can switch off the **Tenant usage keys** setting for the tenant. That action blocks the requests and revokes nothing. Acting on an individual key works differently: to stop one, revoke it, and to replace one, rotate it. These controls apply to tenant usage keys, the beta keys that read usage and estimated cost through the Analytics API.